Three documents show the privacy-legal plugin how a privacy team really operates. The first is the public privacy policy now in force. The second is the team's standard DPA (data processing agreement) template, the one it pushes on customers or vendors. The third is a single privacy impact assessment (PIA) that the user is content with. Anthropic's claude-for-legal repository places this request in Part 4 of the cold-start interview, a 3-4 minute step called "Seed documents".